**Talk transcript excerpt: release 3.0.0 as the baseline for Claude Enterprise MCP tunnels**

"Let me spend two minutes on one release of the MCP tunnel stack, the chart and images you deploy to run a tunnel. The date is December 15, 2026, and the release number is 3.0.0.

"Two things were published for the first time that day. Kubernetes teams got Helm chart 3, as `tunnel` version `3.0.0`. Teams on Docker Compose got the reference Docker Compose file. The chart's digest is in your handout, so nobody has to copy it by ear."

```text
tunnel 3.0.0
sha256:0a37c8cdadc366611c92db24d0c13bb616484d036acf7454b1d275fe9d92aa17
```

"The release had two images, the proxy `tunnel-gateway` at `v1.0.0` and the tunnel client `tunnel-client` at `v0.4.9`. Both covered `linux/amd64` and `linux/arm64`.

"Someone asked me earlier where the setup component lived. It ran out of `tunnel-gateway`, the same image as the proxy. If that component created your certificate authority, the CA, then the algorithm was ECDSA P-384."

*Audience question: We run Docker Compose and never install the chart. Are our images supported?*

"Support is stated in terms of the chart version, and the images follow it. Anthropic supports the images that belong to release 3.0.0 and to the releases after it, so the thing to establish is which release your images came from. The minimum release isn't fixed forever, but Anthropic gives notice ahead of raising it."